Turning off bypassPermissions mode in Claude Code takes one key from the permission settings, `permissions.disableBypassPermissionsMode`. An organization can include it in the managed settings it deploys, a project can carry it in `.claude/settings.json` or `.claude/settings.local.json`, and an individual can add it to `~/.claude/settings.json`, since all four file types accept it.